The head trader at a wealth firm hears that the advisors are linking an AI assistant to the custodian and to the client database. He wants to know whether it could put through an order or send funds somewhere, and whether messages might go out unseen.

For Claude for Financial Advisors, the plugin that Anthropic offers to advisory practices, the answer on Anthropic's page is no: "Claude doesn't place trades or move money." The written work it produces is also gated. Notes, emails and updates to the CRM (customer relationship management) system are drafted and held until the advisor approves them. An email to a client or a change to a CRM record therefore waits as a draft, and it proceeds only once the advisor has approved it.